**Runbook question: which pattern names point at tools, and what does each one mean?**

There are two. They come from the Claude API's preserved-thinking prefix check, which verifies on models such as Claude Fable 5.1 that nothing before a replayed thinking block has changed:

- `tool_schema_changed` means that an existing tool's description or its `input_schema` was edited.
- `tool_set_changed` means that a plain tool was added or removed.

The damage is the same in both cases: thinking blocks minted before the change are invalidated, and the break is reported as `prefix_binding_mismatch`. Two differences stay out of the runbook because they are not breaks. Reordering tools is fine, and a `defer_loading: true` tool is outside the comparison until something references it.